To avoid regenerating a result because it came back in the wrong shape or at the wrong length, say up front exactly what the output should be. A request for "a ranked list with notes per candidate" sets the format, "a one-page brief" sets both format and length, and "a slide for the QBR" tells Claude a slide is wanted. In a Claude Cowork prompt, this step is called naming the deliverable.